`base_url` and `api_key` are the two options that redirect the standard `Anthropic` SDK client to Claude in Amazon Bedrock on the `bedrock-mantle` endpoint. The first takes `https://bedrock-mantle.{region}.api.aws/anthropic`, with an AWS region in place of `{region}`, and the second takes the developer's bearer token. For `us-east-1` the base URL is:

```text
https://bedrock-mantle.us-east-1.api.aws/anthropic
```

Bearer tokens are the only authentication that works on this path. The standard client does not sign requests with AWS SigV4; the SDK requires a dedicated client such as `AnthropicBedrockMantle` for that.